Telling one environment from another in the Anthropic Terraform provider's `anthropic_beta_environments` results relies on a few fields. An identifier of the form `env_...` appears in `id`, and the label meant for people appears in `name`. Text that a user wrote about the environment is in `description`, which holds null if none was set. Key-value pairs that a user attached are kept as a Map of String in `metadata`.